Guest invitations for a history podcast are written by Claude, but the host wants a veto over who gets contacted. The producer, who maintains the show's Go tooling, needs an email tool that can be refused.

The Claude API Go SDK's beta tool runner always executes requested tools, so the veto is built into the tool. `toolrunner.NewBetaToolFromJSONSchema` takes a name, a description and a handler:

```go
type SendEmailInput struct {
    To string `json:"to" jsonschema:"required"`
}

sendEmailTool, err := toolrunner.NewBetaToolFromJSONSchema("send_email", "Send an email",
    func(ctx context.Context, input SendEmailInput) (anthropic.BetaToolResultBlockParamContentUnion, error) {
        if !approved(input.To) {
            return anthropic.BetaToolResultBlockParamContentUnion{}, fmt.Errorf("denied by the user: %s", input.To)
        }
        if err := sendEmail(input.To); err != nil {
            return anthropic.BetaToolResultBlockParamContentUnion{}, err
        }
        return anthropic.BetaToolResultBlockParamContentUnion{
            OfText: &anthropic.BetaTextBlockParam{Text: "sent to " + input.To},
        }, nil
    },
)
```

Order matters: the producer's `approved` check comes first, so a veto returns before `sendEmail` runs. Handlers for one turn run concurrently, which means `approved` must be safe to call in parallel.